Daily use does not keep an interactive Claude API login alive forever. The refresh token behind a profile in the Anthropic CLI (`ant`) has a hard expiry that doesn't slide forward with activity, so even a heavily used profile eventually starts failing auth. When that happens to a profile that worked before, hold off on other troubleshooting and sign in again first with `ant auth login`.